A line such as `⧉ Selected N lines from <file>` in a Claude Code CLI transcript means that text selected in VS Code went along with the prompt. For as long as the CLI is connected to VS Code, every prompt carries the editor selection and the path of the active file. Limiting this across all files takes two changes in the Claude Code VS Code extension: switch off **Attach Selection**, and switch off **Attach Open File** as well.